**One field name, two jobs: `version` on agent updates and on new sessions**

Claude Managed Agents accepts an optional `version` in two places, and the two are easy to confuse. On an agent update it guards a write. On session creation it selects a configuration.

| Call | With `version` | Without `version` |
|---|---|---|
| Update an agent, `POST /v1/agents/{id}` | 409 unless it equals the agent's current version | The update applies unconditionally |
| Create a session | The session is pinned to that version | The session gets the latest version at creation time |

*On an update*, the field provides optimistic concurrency: the caller states which version it last saw, and the API refuses the write if the agent has moved on. The value must be >= 1. The check looks at the number alone, so a stale `version` draws a 409 even when the fields in the request already equal what is stored. The remedy is to re-read the agent and retry. Supplying it is the recommended default and suits interactive callers.

Dropping it removes the guard. Between concurrent writers the most recent update wins silently, and neither side is told. That behavior fits a hand-rolled sync loop that owns its agent, for example a CI script that pushes checked-in definitions with `agents.update()`.

*On a session*, the field is about reproducibility. In the Python SDK, `agent="agent_abc123"` is shorthand for the latest version, while an object names an exact one:

```python
session = client.beta.sessions.create(
    agent={"type": "agent", "id": "agent_abc123", "version": 4},
    environment_id=environment_id,
)
```